**Troubleshooting (MCP tunnels, Claude Platform): three issue types**

Troubleshooting is Anthropic's diagnostic guidance for MCP tunnels on Claude Platform, a research preview feature available by access request. It addresses three kinds of problem: routing, TLS and connectivity. After a Helm install on Kubernetes, it is meant to be consulted when the end-to-end check from a Managed Agent session or a Messages API request fails, alongside the pod logs of the `mcp-proxy` and `cloudflared` containers. The guide lives at https://platform.claude.com/docs/en/agents-and-tools/mcp-tunnels/troubleshooting.